**Errors Rust catches that Zig leaves to runtime**

Using a value after it has moved, or freeing it twice, does not compile in Rust, and there is no free call to forget because drop is automatic. Ownership of a returned buffer passes to the caller:

```rust
fn read_config() -> Vec<u8> { 
let buf = vec![0u8; 1024]; 
// ...fill buf... 
buf // ownership moves to the caller; memory is freed automatically 
} 
```

Zig, like C and C++, leaves freeing to the programmer, so omitting `defer allocator.free(buf)` compiles and produces a leak seen only at runtime. Anthropic's article on code migrations with Claude Code identifies this difference, manual memory management, as the gap in Jarred Sumner's port of Bun from Zig to Rust.